**Q: How do I present a fair case for or against paying for Claude API fast mode?**

Bring three things. First, timings from your own workload, since seconds depend on the model, the workload, traffic load, time of day and the network. Second, the added spend, counted against your cost limit: fast mode (the `speed` request field) runs the same model and buys faster output with dollars.

Third, a comparison. Show what the changes that add no cost achieve on their own, such as a tighter output shape or a lower effort level, and place those results beside the fast mode results. Readers can then see what the paid option delivers relative to what is available without extra spend. Every version in the comparison should also pass your quality eval.